Two timestamps a few seconds apart puzzle a developer at a car-wash membership app, who is loading records of Anthropic staff views into a spreadsheet and has only one "time" column.

The records are Access Transparency `anthropic_access` activities from the Compliance API Activity Feed. This excerpt shows the fields in question:

```json
{
  "id": "activity_013b013744txqZtFHLUaRqLr",
  "created_at": "2026-06-08T17:12:09.812446Z",
  "accessed_at": "2026-06-08T17:12:06.478035Z"
}
```

Both timestamps are RFC 3339 strings. `accessed_at` is when the access occurred, so it answers "when was this viewed?" It might be earlier than the moment the activity becomes visible in the feed. `created_at` is when Anthropic recorded the event. An event usually shows up in the feed shortly after `created_at`, but it can lag.

The string `id` uniquely identifies the activity, which makes it a suitable key for each spreadsheet row.